**Q: Our sales team just got Claude Cowork. Is there a short guided example for getting ready for a customer call, and what would I end up with?**

Yes. Claude Academy has a use case called "Call prep," a Sales workflow for Claude Cowork that takes about 10 minutes. What you get at the end is a prep sheet that answers two questions: where the deal stands right now, and what you should ask on the upcoming call. Along the way you optionally add the Sales plugin, connect your tools, point Claude at a folder of deal files, and run a prompt that writes the sheet. It also shows how to turn the result into a reusable skill and run it on a schedule.